**Finding who has a skill, and giving or taking skills, in Zoom Contact Center**

Which users have a given skill? Zoom Contact Center answers through a GET request on the skill's users path, operation `listSkillUsers`:

```
GET /contact_center/skills/{skillId}/users
```

Going the other way, the skills of one user come from GET `/contact_center/users/{userId}/skills`, named `ListAUserSkills`. Giving that user skills is a POST to the same address, named `assignSkills`. Taking one skill away from the user is DELETE `/contact_center/users/{userId}/skills/{skillId}`, which unassigns the skill and carries the operation ID `deleteASkill`.